**Getting PMs, marketers and sellers onto one competitive grid**

Product managers, marketers and sellers can discuss where a product is exposed from a common basis when they all use the same competitors, the same matrix taxonomy and the same scoring language. In Claude Cowork, those three elements travel together inside a skill you have tailored. Customize `/competitive-brief` from the Product Management plugin, then share it with the team.